**Who can put a certificate authority on an MCP tunnel?**

An Owner or Primary Owner does it, working in claude.ai. For a Claude Enterprise MCP tunnel that uses your own certificates, come prepared with OpenSSL 3 and a `ca.crt` whose certificate authority (CA) satisfies the CA certificate requirements and is dedicated to this tunnel. The Owner receives that file, while the CA key remains secret. From **Organization settings > Tunnels**, the Owner goes to the tunnel's page, where the control that adds the file is **Add certificate**.